March 2, 2026 is the date from which anonymous joins to external meetings through the Zoom Meeting SDK for Web are blocked, according to the error-code reference in the Zoom plugin for Claude. From then on a join must supply a valid OBF or ZAK token, passed in the `obfToken` or `zak` join parameter. An anonymous attempt fails with `4012` NOT_ALLOW_ANONYMOUS_JOIN. If the token is missing or invalid, the developer should verify that it is not expired or malformed; that error is `4013` USER_LEVEL_TOKEN_NOT_HAVE_HOST_ZAK_OBF.